**My Bedrock agent update gets rejected after I add an MCP server. What are the rules for that list?**

A likely cause is a server that no toolset points to. In the Claude Managed Agents Update Agent endpoint on Amazon Bedrock (beta), every entry in `mcp_servers` must be referenced by an `mcp_toolset` in the `tools` that the agent has after the update, and unreferenced servers are rejected. In a returned agent, a server named `example-mcp` pairs with a `tools` entry containing these fields:

```json
{"mcp_server_name": "example-mcp", "type": "mcp_toolset"}
```

The other rules: names must be unique, and the list holds at most 20 servers. `mcp_servers` is also a full replacement, so include the servers you want to keep. Omitting the field preserves the current list, while an empty array or `null` clears it.